**Q: Oops. During setup of our MCP tunnel for Claude Enterprise, a teammate entered the wrong domain. Are we stuck with it forever?**

No. When setup has stored a wrong domain or a wrong ID, you can correct that value. The procedure is at https://platform.claude.com/docs/en/agents-and-tools/mcp-tunnels/claude-enterprise/correct-a-domain-or-id.

Other setup problems fall under setup repairs, which include running setup again and revoking a CA (certificate authority) that is unused. Those steps are at https://platform.claude.com/docs/en/agents-and-tools/mcp-tunnels/claude-enterprise/repairs.

Don't reach for **Archive** in the tunnel's three-dot menu as a quick reset, because archiving a tunnel is permanent. If you have only a symptom or an error and don't know the cause, MCP tunnel troubleshooting matches it to a fix.